**A paused subscription and Claude Code scheduled tasks**

Pausing a Claude subscription puts your Claude Code cloud scheduled tasks on hold, and they don't run for as long as the pause lasts. When the subscription is active again, you have to turn the tasks back on. Cloud scheduled tasks, formerly routines, are saved configurations of a prompt, repositories and connectors that run automatically, and they are in research preview.